**The 467,000-token summarization point in Claude Desktop**

About 467,000 tokens became the length at which Claude summarized a long conversation in Claude Desktop's Claude tab, a change that cost less. It arrived on December 17, 2026, in v19.39161.1, among the changes for third-party deployments. The models whose conversations followed this new timing were Claude Haiku 5.5 and Claude Sonnet 5.5.